**From an array of colored blocks to a drawn grid**

Starting with nested arrays of characters and colors, a Claude Code mod needs one base64 string before the terminal can show them as a grid. The JavaScript route flattens the rows, turns each pair into three numbers with `0x01000000` (the terminal's default) as background, puts them in a `Uint32Array`, views its buffer as a `Uint8Array`, and calls `toBase64()`. The result becomes the `cells` prop of `Raster`, which exists only in the terminal.

```javascript
const DEFAULT_COLOR = 0x01000000
const rows = [
  [['█', 0x2e7d32], ['█', 0xf9a825], ['█', 0xc62828]],
  [['█', 0x2e7d32], ['█', 0x2e7d32], ['█', 0xf9a825]],
]
const numbers = rows.flat().flatMap(([char, color]) => [char.codePointAt(0), color, DEFAULT_COLOR])
const cells = new Uint8Array(Uint32Array.from(numbers).buffer).toBase64()
Raster({ key: 'grid', columns: 3, rows: 2, cells })
```